**Q: Which step of the employment-legal termination-review skill matters most?**

Step 2, the high-risk flag scan. The skill, in Anthropic's anthropics/claude-for-legal repository, calls it "the most important step" and tells Claude to check every flag listed in the plugin's configuration file, `~/.claude/plugins/config/claude-for-legal/employment-legal/CLAUDE.md`. Each flag marks a circumstance that makes a termination legally risky. The default set has eight:

1. Recent complaint
2. Protected leave
3. Protected class + timing
4. Whistleblower
5. Thin documentation
6. Comparator problem
7. Contract/handbook promise
8. Exempt misclassification

If any of them fires, the skill calls for escalation before the termination proceeds.